**After a long outage, which activities does one request return?**

*Our poller was down all weekend. I expect one `before_id` call to the Claude Compliance API Activity Feed to give me the most recent events and skip only stale ones. Correct?*

It's the reverse. Each page is adjacent to the cursor that you pass, so the first response starts at the point where you stopped. The traversal then walks toward the present one page at a time.

While `has_more` is `true`, the pages still unfetched are the newer ones, lying between that response's `first_id` and now. They stay unread until you finish the loop or run again. Keep requesting with each new `first_id` as `before_id`, and save the cursor only once `has_more` is `false`.